**An agent running blind on Bedrock AgentCore**

Container errors could not be seen at all when the long-horizon coding agent demo was deployed to a fresh AWS account, and its LEARNINGS.md says this made each later debugging step much harder. The OTEL exporter, set up to send logs to CloudWatch Logs, could neither create its log group nor write events, and it failed without reporting anything. The gap in `anthropics/riv2025-long-horizon-coding-agent-demo` was that no `logs:*` permissions existed: `cloudwatch:PutMetricData` was the only action in the CDK-generated `AgentCoreCloudWatchPolicy`.